# Code review: a Create Workspace retry loop on Google Cloud (Anthropic managed)

The submitted Bash script creates a Workspace through Google Cloud (Anthropic managed) and retries on failure:

```bash
for attempt in 1 2 3; do
  status=$(curl -s -o body.json -w '%{http_code}' \
    https://claude.googleapis.com/v1/projects/$ANTHROPIC_GOOGLE_CLOUD_PROJECT/locations/global/claudeOrganization/invoke/v1/organizations/workspaces \
    -H 'Content-Type: application/json' \
    -H 'anthropic-version: 2026-10-21' \
    -H "Authorization: Bearer $(gcloud auth application-default print-access-token)" \
    -d '{"name": "Workspace Name", "external_key_id": "ekey_01SDCCSbTxrXDpWc1phhtcfK"}')
  [ "$status" = "503" ] || break
done
```

**Approved: the URL and headers.** The project-scoped URL on `claude.googleapis.com`, the JSON content type, the `2026-10-21` version header and the bearer token printed by `gcloud` are correct for this platform.

**Blocking: the loop retries every 503.** Create Workspace returns `workspace_created_incomplete` with status 503 when the Workspace was created but part of the request did not take effect, or may not have. The create must not be sent again in that case. The script should stop and print the error's `message`, which explains what to do with the Workspace at `workspace_id`.

**Blocking: the loop gives up on every 400.** The body sets `external_key_id`, the ID of a customer-managed encryption key configuration, also called an External Key. If Anthropic's validation of that key runs out of time, the request is refused with `external_key_validation_timed_out` and status 400, and the fix is a short wait followed by another attempt. Branch on the code instead of the status:

```bash
code=$(jq -r '.error.details.error_code' body.json)
```

**Note: no `data_residency` in the body.** The field is optional. Expect the response to show `allowed_inference_geos` as `"unrestricted"`, `default_inference_geo` as `"global"` and `workspace_geo` as `"us"`. The `workspace_geo` value is immutable after creation.